Board secretary Anjali is ready to schedule a vote on the AI policy that Claude drafted for her youth mental health nonprofit. The draft mentions HIPAA for health information, so she assumes the legal side is settled.

It is not settled yet. An AI policy drafted by Claude addresses common considerations like HIPAA for health information, but legal compliance varies significantly by location. Two steps come before the vote. First, Anjali asks Claude to research the regulations specific to her state or country, filling in the bracket:

```
What AI-related regulations apply to nonprofits in [your state/region]?
```

Second, she has legal counsel review the policy to ensure that it meets her jurisdiction's requirements. Board adoption follows that review, so she puts the vote on the calendar for after counsel has responded.